**Q: We're deploying self-hosted Claude Managed Agents in AWS GovCloud. I read that `bedrock` supports async tools, so can our sessions use them?**

AWS GovCloud is an exception. Async tools are available with the `anthropic`, `bedrock`, `vertex`, and `foundry` inference providers, but in AWS GovCloud you should leave out `async_tools` when you create a session. The same instruction applies to the `gateway` provider, which is your own model gateway.

Look for the right spelling when you remove it from session-creation code. The field is `asyncTools` in Java and PHP, `AsyncTools` in C# and Go, and `async_tools` otherwise.